Ravi is a front-end developer who lives in VS Code, and his teammate Hana runs local Claude Code sessions in the Claude desktop app. A friend sent them terminal instructions for getting Claude to security-check its own edits, but neither of them works at a terminal prompt.

What they want is the security-guidance plugin, which has Claude review its code changes for common vulnerabilities and fix them in the same session. Its installation differs outside the terminal.

Ravi, in the Claude Code VS Code extension, installs it from the **Manage plugins** dialog. Hana, in a local session of the Claude desktop app, follows the Desktop app steps for installing a plugin. Those steps cover her local sessions. If she later uses an SSH session in the desktop app, she should install the plugin on the remote machine.